**Right now my Python script creates a Claude Managed Agents session and then sends the prompt separately. How do I write the prompt into the create call itself?**

Add an `initial_events` list containing a `user.message` event. Its `content` is a list of content blocks, here a single `text` block:

```python
seeded_session = client.beta.sessions.create(
    agent=agent.id,
    environment_id=environment.id,
    initial_events=[
        {
            "type": "user.message",
            "content": [
                {"type": "text", "text": "List the files in the working directory."}
            ],
        },
    ],
)
```

The agent and environment must already exist. Because the list isn't empty, the session is created in the `running` status and the agent loop starts in this call, so you can drop the separate send. Claude Managed Agents is in beta, and on Amazon Bedrock most standard session samples need changes.